Seven breakdowns are available for slicing Meta ad results in one Claude marketplace plugin: by age, gender, country, placement, device, hour or dynamic creative asset. An advertiser can apply them to spend, conversions, purchase value, return on ad spend (ROAS), cost per acquisition (CPA) and click-through rate (CTR), viewed for a whole account, a campaign, an ad set or a single ad. The numbers come live from Meta Insights, according to the listing for Lena, by Extuitive.